**Test plan for a client of Update Bundle Repositories (Claude Tag API)**

These cases cover a tool that edits a Claude Tag Bundle's `repositories` (write access) and `read_only_repositories` lists. The API is in beta under the header `experimental-claude-tag-2026-10-21` and is limited to Claude Enterprise organizations.

**Case 1: conflicting write entries.** Send `["acme/*", "acme/api"]` as the write access list. Expect a refusal, since `owner/*` and a repository of the same owner can't share that list.

**Case 2: one bad entry among good ones.**

```json
{
  "repositories": ["acme/*"],
  "read_only_repositories": ["acme/docs"]
}
```

The read-only list names a repository that the write access list covers in the same request. Expect a refusal, then read the Bundle and assert that neither list changed: refusing any entry means storing nothing.

**Case 3: clearing.** Assert that the tool sends its client's empty list: `[]` in JSON, `[]string{}` in Go, `List.of()` in Java, `--repository '[]'` or `--read-only-repository '[]'` in the CLI. The tool shouldn't report that all access has ended, because clearing leaves whatever access a removal leaves.

**Case 4: reused name.** Start each row with a Bundle holding `acme/api`, rename that repository to `acme/api-v1`, and let another repository take `acme/api`.

| Write access list sent | Expected |
| --- | --- |
| `["acme/api"]` | `repository_renamed` |
| `["acme/api-v1"]` | No change |
| `["acme/api", "acme/api-v1"]` | Both repositories granted |

To test granting only the newcomer, send both entries and follow with `["acme/api"]` in a second request.

**Case 5: recovery.** After the first row of case 4, check that the tool reads `error.details.current_names`, finds `acme/api` mapped to `acme/api-v1`, updates its list, and sends it again.